**Q: Can I reuse one enum for the `role` I send when creating an invite and the `role` I read back from the Claude API?**

A single enum built from the request values would be too narrow for responses. The `role` body parameter of `POST /v1/organizations/invites` has five possible values: `billing`, `claude_code_user`, `developer`, `managed` and `user`, with the accepted ones depending on the organization type.

The `role` field on the returned `OrganizationInvite` object is an `OrganizationRole`, which has nine values: `admin`, `billing`, `claude_code_user`, `developer`, `managed`, `membership_admin`, `owner`, `primary_owner` and `user`. The four extra values, `admin`, `membership_admin`, `owner` and `primary_owner`, are not request options when creating an invite. Parse responses with the nine-value set and validate requests against the smaller set for your organization type.